One way to break a session update in Claude Managed Agents (beta) is to reuse the payload from session creation. If that payload names the session's vaults, which are the resources holding credentials, the update is rejected, because the vault list can be given only when the session is created. The field in question is `vault_ids`. It belongs in CreateSession (`POST /v1/sessions`) and must be left out of UpdateSession (`POST /v1/sessions/{session_id}`). A session that needs other vaults has to be created with them from the start.